# How to Check Browser Compatibility in a Zoom Meeting SDK for Web App

The browser-support reference in the Zoom plugin for Claude (`partner-built/zoom-plugin` in anthropics/knowledge-work-plugins) shows two ways to learn what a browser can do: ask the SDK, or test browser features directly.

## Step 1: Ask the SDK

The call depends on which of the SDK's two views the app uses. In Client View, call the method on `ZoomMtg` and read `browserInfo`:

```javascript
// Client View
const requirements = ZoomMtg.checkSystemRequirements();
console.log('Browser compatible:', requirements.browserInfo);
```

In Component View, the same method name is called on `client`, and the result has separate fields for video, audio and screen share:

```javascript
// Component View
const requirements = client.checkSystemRequirements();
console.log('Video supported:', requirements.video);
console.log('Audio supported:', requirements.audio);
console.log('Screen share supported:', requirements.screen);
```

## Step 2: Detect individual features

Four short tests cover four capabilities.

```javascript
const hasHD = typeof SharedArrayBuffer === 'function';

const hasScreenShare = navigator.mediaDevices && 
                       typeof navigator.mediaDevices.getDisplayMedia === 'function';

const hasWebRTC = !!(window.RTCPeerConnection || 
                     window.webkitRTCPeerConnection || 
                     window.mozRTCPeerConnection);

const hasWakeLock = 'wakeLock' in navigator;
```

`hasHD` looks for SharedArrayBuffer, which HD features need and which requires COOP/COEP headers to be enabled. `hasScreenShare` tests for screen capture: it first confirms that `navigator.mediaDevices` exists and then that `getDisplayMedia` is a function on it. `hasWebRTC` is true when any of three names is defined on `window`, the plain `RTCPeerConnection` or its `webkit` and `moz` prefixed forms. `hasWakeLock` reports whether the WakeLock API is present, the API that the Zoom Meeting SDK's Stay Awake feature uses.